While reviewing a pull request for a wedding-planning assistant, a senior developer spots a Python call to Claude on Amazon Bedrock that was adapted from a conversation-summarizing request. The author changed the beta name to another one but left the summarizing argument in place.

Through InvokeModel, the API that the Anthropic SDK calls on `bedrock-runtime`, a beta is sent as its name together with that beta's own parameter. For compaction on demand, the beta that summarizes a conversation, these two arguments of `client.beta.messages.create` belong together:

```python
betas=["compact-2026-09-04"],
compaction={"type": "summarize"},
```

Switching to a different beta means replacing both lines: the other beta's name goes in `betas`, and its parameter takes the place of `compaction`. The SDK puts the `betas` value in the request body, where InvokeModel reads the `anthropic_beta` array. The SDK to use is the last major version before API version `2026-10-21`.